**Files scattered across a laptop**

Diego, a UX researcher at an education company, has his evidence in four places: survey comments in Downloads, a ticket export on the desktop, sales notes from a colleague and interview transcripts buried in a subfolder. He wants one summary drawn from all of it.

In Claude Cowork, the answer is a working folder. Diego drags the files into one folder on his machine and points Claude at it, for example `Product / voc-q2`:

```
nps-verbatims-q2.csv
zendesk-export-feedback.csv
sales-call-snippets.md
interview-01-ops-lead.docx
```

These are an NPS survey export of customers' own comments, a support ticket CSV, sales call snippets and an interview transcript. Claude reads from the folder and writes the Voice of Customer brief, a one-page summary of feedback themes, back to the same place. The folder name appears in Cowork's chat bar.